# Design note: scan telemetry for Claude Desktop on 3P

**Goal.** Give administrators a view of skill scanning, the feature in Claude Desktop on third-party (3P) that checks user-saved skills (and, from 20.10192.0, uploaded plugins) for malicious content.

**Where the data comes from.** The Enterprise Admin Console can turn scanning on but shows no scan results. We therefore set `otlpEndpoint`, after which the app delivers scan records to our own OpenTelemetry collector. This depends on a second setting: if `otlpDesktopLogLevel` is `off`, Claude Desktop sends none of these records.

**What a record holds.**

* The identity of the user
* The skill's or plugin's name
* The scan result
* The model's summary, if the scan produced one

**The summary attribute.** The summary may contain quotations from the skill or plugin. Content capture doesn't govern it, and it is sent even with content capture off. The place to remove it is the collector, by dropping `scan_summary`. Keeping or dropping it is a choice to record when the pipeline is built.

**Volume and spend.** A new scan starts on each save, so a user who edits one skill five times causes five scans. Size matters as well: one scan of a 1 MB skill or plugin can use several hundred thousand input tokens, and the organization pays its inference provider for them. Claude Desktop 20.12914.0 or later splits a longer plugin into parts and makes at least one request per part, so one scan can mean several provider requests.